`TextBlock` is the block type that carries the answer text in a Claude response read with the Anthropic C# SDK. Whenever the response includes thinking, one or more `ThinkingBlock` items come ahead of it in `Content`. Its position thus depends on what precedes it, and code locates it by type with `TryPickText` or with `OfType<TextBlock>()` after unwrapping each item through `.Value`.

```csharp
foreach (var block in response.Content)
{
    if (block.TryPickText(out TextBlock? text))
    {
        Console.WriteLine(text.Text);
    }
}
```